**Q: Can a plausible, even true, answer still fail the Claude Cookbook RAG eval?**

Yes. In the recorded end-to-end evaluation of the Claude Cookbook "Retrieval augmented generation" guide (July 2, 2024), the judge model, Claude 3.5 Sonnet, marked a generated answer incorrect when it missed the key point of the reference "Correct Answer", even if its content may have been valid. One case involved the advantage of prompt engineering. The generated answer cited resource efficiency and cost-effectiveness. The judge acknowledged that these may be real benefits, but the expected point was that a model can be adapted through domain-specific context in the prompt, without retraining. Because that point was absent, the judge returned `<is_correct>false</is_correct>`.